**Forum answer: "Our backend can use these models, so why can't our app?"**

> We're in the Cyber Verification Program and on Legacy ZDR. Our Developer API keys reach Claude Mythos models and Claude Opus 5.6. Our Mac app uses App Attest and gets neither. What's wrong?

Two separate rules apply, and only one of them has a fix.

Some background first. App Attest, used through the beta Claude for Foundation Models Swift package (OS 27 betas required), lets an iOS or macOS app call the Claude API with no embedded key and no proxy. Each installation proves to be a genuine, unmodified build, and Anthropic hands the device a short-lived token billed to your workspace.

**Claude Mythos models: not available.** Anyone can install your app, so it is restricted to Claude models offered to all customers. Special-access models and relaxed safeguards are excluded, and your organization's access through the Cyber Verification Program or a similar program doesn't extend to the app.

**Claude Opus 5.6: fixable.** This is a Covered Model, as is Claude Fable 5.2, and Covered Models require 30-day data retention. Under legacy zero data retention (Legacy ZDR), an App Attest app's requests to them come back with a 400 error, even when your Developer API keys can call them with Legacy ZDR. Enabling 30-day retention for the app's workspace allows the requests.

Know two consequences before you change it:

- The setting also covers Developer API key requests in that workspace, so any backend traffic there is included.
- When the app calls a Covered Model, Anthropic retains the request, including its earlier messages, and the response. State this in your App Store privacy details and in your privacy policy.